The skill `delegating-to-agents` is the one item listed as included in the Delegating to Agents plugin on the Claude marketplace. According to the listing, it hands bounded work to another AI agent and supplies four things with the handoff: a complete brief, an isolated workspace, progress updates that can be watched, and results that are reported back up the chain.